`config.cloud.networking` is the network configuration policy of a cloud environment declared with `anthropic_beta_environment` in the Anthropic Terraform provider. It has two optional policy types, `limited` and `unrestricted`. Only `limited` has nested attributes; `unrestricted` has none. If `networking` is omitted on an update, the environment's existing value is preserved.

```terraform
config = {
  cloud = {
    networking = {
      limited = {
        allowed_hosts = ["api.example.com"]
      }
    }
  }
}
```